**My budgeting sheet has a single "cost per 1,000 tokens" column for Claude. Is that how the API is priced?**

Not quite, on two counts. Claude API pricing is stated per million tokens, and it is stated for input and for output, so your sheet needs two rates and a unit of one million. The current figures are on the Pricing page of the Claude Platform docs:

`https://platform.claude.com/docs/en/about-claude/pricing.md`

Keep input and output token counts in separate columns, divide each by one million, and multiply by the matching rate from that page. If you prefer to keep a per-thousand column, divide the published rate by 1,000. The URL ends in `.md`, so `curl` or a web fetch tool gets the page as Markdown.